**My team pushes to draft PRs dozens of times a day, and we get outside contributions from forks too. With Claude Code Review set to review on every push, are we paying for all of those?**

No. Automatic reviews in Claude Code Review pass over two kinds of pull request: drafts and those that come from forks. Pushing to either kind doesn't add reviews, even when the repository's **Review runs** setting is **After every push**.

The skip concerns automatic reviews and lasts, for a draft, only while it is a draft. In a repository set to **Once after PR creation**, for example, marking the pull request ready for review is one of the events that starts a review.